Yuki coordinates outreach for a translation agency. A client has changed jobs, two new leads need saving, and one person should be taken out of an email series after asking to talk next quarter instead. She wants to know which tools in Claude's Apollo connection relate to these changes.

The Apollo.io connector for Claude lists these tools in the Claude marketplace:

```
apollo_create_contacts
apollo_update_contacts
apollo_add_contacts_to_sequence
apollo_remove_contacts_from_sequence
apollo_list_email_accounts
```

The first two concern contacts, the people saved in Apollo: one creates them and one updates them, which suits the new leads and the client's job change. The next two concern sequences, Apollo's multi-step email series, and add or remove contacts. The listing says contacts are added to existing sequences with the user's confirmation. The last tool, `apollo_list_email_accounts`, is the one listed for email accounts.